**Q: For the June 2026 Claude Enterprise activation credits, what actually triggered the $1,000? One of my developers had already used Claude Code on our Enterprise plan in May. Did she qualify?**

She did not. Under the Claude Enterprise per-seat activation credits promotion that Anthropic announced on June 2, 2026, the trigger was a user's first message in Claude Code or Claude Cowork. An eligible user on a usage-based Claude Enterprise plan received $1,000 in usage credits on sending that first message, but only if they had never used either product on a Claude Enterprise plan before. Your developer's May use of Claude Code on your Enterprise plan failed that condition, and earlier Cowork use on an Enterprise plan would have failed it the same way.